**`/login` and `claude auth login` for renewing a claude.ai login**

`/login` at the Claude Code prompt and `claude auth login` in the shell both let you sign in again in the browser, which is how a stored claude.ai login is renewed. Simply using Claude Code doesn't extend it. For timing, run `claude auth status --text` (v2.1.318 or later) and read the line starting with `Sign-in`, which gives two dates; sign in again before the earlier one. If the line reads `any day now` or `may have ended`, sign in immediately.